`schedule`, on a Claude Managed Agents (beta) deployment, is an object that tells the platform when to create sessions for the agent. Its `type` is `"cron"`, its `expression` is a cron expression, and its `timezone` is an IANA name. Minute-level granularity is the maximum, so nothing finer than one minute can be scheduled. This value means 8:00 PM on Fridays in New York:

```json
{"type": "cron", "expression": "0 20 * * 5", "timezone": "America/New_York"}
```